**We're an AWS shop running Claude through Amazon Bedrock. What's different about Enterprise Frontier Safeguards there?**

Three things stand out for Enterprise Frontier Safeguards (EFS), the beta Zero Data Retention (ZDR) offering for Claude's most capable models, when you use Amazon Bedrock.

Access comes through AWS. Availability depends on your agreements: if your organization has a Business Associate Agreement (BAA) with Anthropic, EFS is not currently available to you on Amazon Bedrock. Claude Opus 5.6 is also handled differently. EFS on Amazon Bedrock might not write that model's data to your bucket, and eligible customers can qualify for ZDR on Claude Opus 5.6 without having a bucket at all.